**Placing signature fields in a PDF with Claude**

*Claude reads PDFs natively, so I figured I'd skip my render-to-image step and ask where the signature lines are. Any reason to keep it?*

Keep it for anything that needs boxes or points. With Claude's PDF support, pages are rasterized (converted to pixel images) on the server at dimensions you don't control, so the returned coordinates can't be reliably mapped back onto the page.

Rasterize each page yourself and pre-resize it to the size your model's resolution tier would produce. An A4 page rendered at 1075×1520, for instance, should go to 924×1307 for a standard-tier model, while a high-resolution-tier model takes it unchanged. Send those images and ask for pixel coordinates, which then match the files you hold one-to-one.